A user who wanted a Remote Control session to appear in claude.ai/code under a title of their own choosing, such as "My Project", could supply one starting with Claude Code 2.1.69, released March 5, 2026. Supplying the title was not required. There were two ways to write it: as `--name "My Project"`, or as plain text after the slash command, as in `/remote-control My Project`. The optional name argument applied to both `/remote-control` and `claude remote-control`.